**Machine-to-machine auth in MCP**

Some Model Context Protocol (MCP) connections run from one machine to another, with no person available to log in interactively. The official extension for this case is OAuth Client Credentials, whose identifier is `io.modelcontextprotocol/oauth-client-credentials`. It is opt-in, so client and server must both declare it under `extensions` in their capabilities. A client's support for core MCP authorization is tracked apart from its support for this extension; the `ext-auth` repository and the extension's specification give current status.